Recycling looks tempting when a customer's workspace falls idle, but under Enterprise Frontier Safeguards on Claude Platform it sends the newcomer's safety data to the bucket and key of whoever the workspace was first made for. A workspace and its user profile serve one customer only, and the pairing is fixed at creation. In the Admin API, the pairing comes from putting the customer's user profile ID in `user_profile_id` on the create-workspace call.